**Q: I'm reading through the claude-quickstarts docker-memory demo, and throwing away the container after every session makes me nervous. Surely the agent's memories get deleted along with it?**

They don't, because the server keeps the memories and the container only works on a downloaded copy. In this demo each session's Docker container does four things. It downloads the session's memory store to `/mnt/memory/<store-slug>`, it serves the agent's tools, it syncs memory edits back while the session runs, and then it exits. Since edits go back to the server during the session, nothing about the store depends on the container surviving. That is why the demo treats containers as disposable.